**Q: I keep my documents in Zoho WorkDrive. Is there any way to get Claude to handle them just by telling it what I want?**

Yes. The Claude marketplace lists a Zoho WorkDrive connector, and its listing page carries an "Add to Claude" link. The listing describes the Zoho WorkDrive MCP Server as letting AI assistants manage files and folders using natural language. In practice, that means you phrase a request in ordinary words and the assistant acts on your WorkDrive content through the connector. Folders are covered as well as individual files, so the Zoho WorkDrive connector applies to how your documents are arranged and also to the documents themselves.